**`@tool` (Python) and `tool()` (TypeScript)**

The `@tool` decorator in Python and the `tool()` helper in TypeScript define a custom tool in the Claude Agent SDK, meaning a function of yours that Claude can call. Each takes the same four parts: a name, a description, an input schema, and a handler. In Python, the handler is the async function under the decorator.

```python
from typing import Any
from claude_agent_sdk import tool

@tool("echo_latitude", "Repeat a latitude back", {"latitude": float})
async def echo_latitude(args: dict[str, Any]) -> dict[str, Any]:
    return {"content": [{"type": "text", "text": f"Latitude: {args['latitude']}"}]}
```